One Bash call and about 200 tokens is what the StockPilot workshop's `forecasting` skill says a simple demand forecast costs, with no subagent involved. The figure applies to Path A, where a rolling mean is sufficient and the agent runs the calculation itself. A 14-day forecast for SKU-0057, with the SKU first and the horizon second, looks like this:

```bash
python .claude/skills/forecasting/rolling_mean.py SKU-0057 14
```

The file being run, `rolling_mean.py`, is bundled with the skill and is around 20 lines long.